A freelance web designer sends screenshots of agent-built landing pages back to the model but is unsure what to ask it to examine. Anthropic's article on the Claude Agent SDK lists four things to check in visual feedback. Layout covers whether elements are positioned correctly and spacing is appropriate. Styling asks whether colors, fonts and formatting appear as intended. Content hierarchy is about information appearing in the right order with proper emphasis. Responsiveness asks whether the page looks broken or cramped. That last item comes with a caution from Anthropic: a single screenshot has limited viewport information. The designer can turn the four items into a review checklist for each render, while remembering that one image at one screen size says little about how the page behaves at other sizes.